An inventor whose disclosure is turned down should be able to understand exactly why. Telling them which specific disclosure barred the invention, and when the US one-year bar ran out, meets that standard; the bare phrase "Not patentable" fails it. This rule on concrete reasons applies to each DECLINE issued by `/ip-legal:invention-intake`, the first-pass invention disclosure screening skill in the ip-legal plugin of Anthropic's claude-for-legal repository.